**Starting a Claude Agent SDK agent from existing repo code**

Some developers prefer to begin with code they can clone from a repository. For the Claude Agent SDK, a minimal project exists for that purpose, and it is written in TypeScript. It is a small starting point to try before a full application. The project is called Hello World, and it is found in Anthropic's `claude-agent-sdk-demos` repository on GitHub under the directory `hello-world`.